`name` and `description` are two string fields in the object returned by the Claude API's Get Compliance Group endpoint, `GET /v1/compliance/groups/{group_id}`. The first holds the group name and the second holds the group description. For a group called "Engineering Team" that is described as covering all members of the engineering organization, they look like this:

```json
"description": "All members of the engineering organization",
"name": "Engineering Team"
```